**Q: I'm new to Zoom's Video SDK and want simple record and stop buttons on my web page. Which calls do I need, and what should I do about failures?**

Use `startCloudRecording()` to begin and `stopCloudRecording()` to end. In the Zoom Video SDK for Web, both are awaited on the recording client, which you get from `client.getRecordingClient()` after joining a session. The cloud recording guide in the Zoom plugin, in Anthropic's knowledge-work-plugins repository, wraps each call in try/catch to handle failures:

```javascript
try {
  await recordingClient.startCloudRecording();
  console.log('Recording started');
} catch (error) {
  console.error('Failed to start recording:', error);
}

try {
  await recordingClient.stopCloudRecording();
  console.log('Recording stopped');
} catch (error) {
  console.error('Failed to stop recording:', error);
}
```